The renewal-tracker skill, in the commercial-legal plugin of Anthropic's claude-for-legal repository, draws a line between tracking a renewal and acting on one. Tracking a renewal date counts as research. Acting on it counts as a consequential legal step, and that covers sending a notice of non-renewal, letting an auto-renewal fire, and countersigning a renewal form. The reasoning is that the user is either committing to another term or terminating the relationship.